An email match with an existing account is one outcome to handle in connector sign-up with Claude, the Claude Platform beta that lets people sign up for your product while adding your connector. When the match requires the person to log in to that account first, keep Claude's saved authorization request and ask for a new login. A login to the matching account means you link it and move on to your permission screen, where the person allows Claude access. A login to any other account means no link.